A developer new to the Anthropic C# SDK codebase is adding a public method that finds an item by key. He is unsure where to check for missing values and what to throw when something isn't there.

The style notes in the CLAUDE.md guide of anthropics/anthropic-sdk-csharp settle each case. Public entry points guard reference arguments with `ArgumentNullException`. Past that boundary, values the signature declares non-nullable don't need re-checking. Data that turns out absent or malformed at runtime, such as API payloads, raw JSON or URI segments, gets a descriptive `AnthropicInvalidDataException` rather than a null reference exception.

His lookup should come as a pair of methods. `TryGetX` returns `null`/`false`, and `GetX` throws `KeyNotFoundException` by going through the `Try` variant.